**Where an MCP transport or session change does not belong**

A proposal to alter how the Model Context Protocol (MCP) transport layer works, or to modify the session model, falls outside one group's remit even when file handling motivates it. Those two kinds of change appear on a short out-of-scope list, together with server-to-client delivery of small files. The list comes from the charter of the MCP File Uploads Working Group.